### Deploy call arrived before the security scan finished

"Messages API, `claude-opus-5-6`, async tools. I answered `security_scan` with `status: "running"`, and the next response called `deploy`. I assumed tool calls ran in order. What do I do with that call?"

Refuse it. Async tools let your application mark a slow call as running and deliver its `tool_result` later, and Claude keeps working in the meantime. That means it can call a risky tool, such as a deploy, refund or payment, before a pending approval or check has passed. Your application should turn the call down until its own records show a pass:

```python
def deploy(build_id):
    if not scan_passed(build_id):  # your own records
        return "Refused: no passing scan is recorded for this build."
    return run_deploy(build_id)
```

Here, `scan_passed` and `run_deploy` are your own functions.